Lena built a passage finder for her theater's stage crew handbook. Simple questions bring back the right parts, but some questions return passages she didn't expect, and she suspects a mistake in her code.

A coding mistake isn't the only possible explanation. She followed the basic retrieval-augmented generation (RAG) implementation from the Claude Academy course "Building with the Claude API": chunk the text by section, generate an embedding (a numeric representation) for each chunk, add the embeddings to a vector store, embed the user's question, and search for the most relevant chunks.

That five-step implementation works well for basic cases, but there are scenarios where it doesn't perform as expected. The course continues with improvements that make a RAG system more robust and accurate, so those later lessons are Lena's next step.